The "Important Notes" list, placed after the JSON format in Anthropic's batch content moderation prompt for Claude, includes two instructions about the assessment itself:

```
Important Notes:
- Remember to analyze every message for a violation.
- Select any number of violations that reasonably apply.
- Do not include markdown formatting or code fences in your response.
```

The first line tells Claude to examine each message in the batch. The second leaves the number of reported violations open, provided that they reasonably apply. The remaining line concerns the format of the reply.